**Add a channel rule…** is an option on the **Channels** tab of Claude Tag's admin settings, under **Claude's access**. A channel rule added with it also shows up as a row in the **Auto-join channels** table, the table of Slack channel name patterns that sits in the **Channels** group on the **Advanced** tab.